**Can the handoff report just say a monitor was "very noisy" this week?**

Not under the template used by the `oncall-handoff` skill in the claude-tag-oncall plugin. Its "Quantify" rule says to replace qualitative words with the figure and its window, linked to where the figure came from. So "very noisy" becomes a count of fires over a stated period, with a link the incoming oncall can open to check it. The same shape appears in the template's incident blocks, where impact is written as a number, a unit and a window. The template is a default, and a team whose playbook or runbook defines a different one uses its own.